The `com.anthropic` group holds five cloud platform artifacts for the Anthropic Java SDK, each installed alongside the base `anthropic-java` dependency:

- `anthropic-java-aws` supports Claude Platform on AWS and is in beta.
- `anthropic-java-bedrock` supports Amazon Bedrock.
- `anthropic-java-foundry` supports Microsoft Foundry.
- `anthropic-java-google-cloud` supports Claude Models on Google Cloud (Anthropic managed) and is in beta.
- `anthropic-java-vertex` supports Claude Models on Google Cloud (Google managed).